Late on a Friday, a platform engineer named Adaeze tries to run the evals for her team's Claude Code plugin. `claude plugin eval` exits 1 before doing anything and prints:

```text
`plugin eval` is currently unavailable
```

Her build is current, so she begins combing through settings files for a switch she might have flipped. The search won't help. This message, from `claude plugin eval` or `claude plugin eval init`, means Anthropic has switched the command off server-side, and nothing on her machine turns it back on.

On a current Claude Code build, the step is to try again later after another update:

```bash
claude update
```

The similar "currently in early access" message is a separate case, shown by builds older than v2.1.269.